# Code review: a `cma-values.yaml` ported from GKE to EKS

A teammate proposes this settings file for the `cma-sandboxes` Helm chart, which installs Claude Managed Agents (CMA) self-hosted sandboxes on Kubernetes:

```yaml
platform: eks
gke:
  dns: cloudDns
egress:
  mode: fqdnGke
  cmaServer:
    public: true
    cidr: 10.20.0.5/32
sandbox:
  warmPoolSise: 2
```

Helm validates the file before it sends anything to the cluster and stops with a message naming the setting to fix, so this file will not install.

1. **`gke.dns: cloudDns`.** GKE-only settings are refused on other platforms. The group covers `gke.dns` set to `cloudDns` or `nodeLocalCache`, a named `gke.sandboxAPIVersion`, and `egress.mode: fqdnGke`. Delete the `gke` block.
2. **`egress.mode: fqdnGke`.** Remove it for the same reason. Off GKE, `publicInternet` is the sole mode, and a NetworkPolicy of our own cannot narrow `cma-sandbox-internet`, since Kubernetes passes traffic that any one policy allows.
3. **`egress.clusterCIDRs` is empty.** `fqdnGke` tolerates that, but `publicInternet` refuses it unless `egress.clusterIsPrivate` is `true`.
4. **`egress.cmaServer` names two locations.** It must name exactly one; none is refused too.
5. **`warmPoolSise`.** Unknown settings are errors, so correct it to `warmPoolSize`. A value above 0 is refused only on `gke`, which keeps no warm pool.

Other refusals this file avoids: a missing `platform`, an empty `image.registry`, one image's digest without the other's, and `gke.dns: nodeLocalCache` without `gke.kubeDnsUpstreamIP`.

After the edits, run the same checks and read the rendered objects without touching the cluster:

```sh
helm template cma oci://us-docker.pkg.dev/anthropic-public-registry/sandboxes/charts/cma-sandboxes --version <version> --namespace cma -f cma-values.yaml
```

For the `gke` file this was copied from, that command renders the template and warm pool at `v1alpha1`; append `--api-versions extensions.agents.x-k8s.io/v1beta1` when the cluster serves `v1beta1`.